An assistant in a group chat can be limited to answering only when it is addressed. iMessage offers no structured @mentions to detect, so the iMessage channel plugin for Claude Code relies on regex alone: a group message triggers a response only if it matches one of the expressions in `mentionPatterns`. This behavior is switched on per group, in the group's entry in `access.json`, with `"requireMention": true`.

```jsonc
"iMessage;+;chat123456789012345678": {
  // true: respond only on mentionPatterns match.
  "requireMention": true,
  "allowFrom": []
}
```